**Claude called my tool while I had a file open on the side, and all I got was a card in the chat. Why didn't my fullscreen-only MCP App take over?**

Claude's side panel was already in use. A view, one rendered instance of your MCP App's UI, that lists `fullscreen` but not `inline` in `availableDisplayModes` is represented in the conversation by a card. On a tool call, Claude tries to open such a view in the side panel without a click. If the panel shows something else, such as a file or another connector's view, the new view waits behind its card in the conversation. The user can open it from the card.